A connect token authenticates the tunnel client's outbound TLS connection in a Claude Enterprise MCP tunnel. Stolen alone, it doesn't let the thief read the tunnel's requests, because the TLS session between Anthropic and the organization's proxy prevents that. It does let the holder divert requests to a tunnel client of their own, and requests diverted this way can fail.